SDK workers for self-hosted Claude Managed Agents (beta), offered in Python, TypeScript and Go, support always-on polling, webhook-triggered operation, sandbox per session, and custom tools. The `ant` CLI worker shares two of those four capabilities: always-on polling and sandbox per session. It cannot be triggered by webhooks, and it does not support custom tools.